A bookkeeper at a mid-sized firm in Stuttgart notices that his company's software comes mostly from Germany and the rest of Europe. He wonders whether Claude can reach programs such as DATEV and Lexware at all.

The AnythingMCP plugin in the Claude marketplace has a group of ready-made connectors for German and European business software. A connector turns a system's API into tools that Claude can use, and each ready-made one is added with one click. The group includes weclapp, DATEV, easybill, Billbee, Xentral, Personio, Lexware, Shopware, ScopeVisio, Odoo, Bitrix24 and Deutsche Bahn. The listing also names SAP among the systems that AnythingMCP connects Claude to. Both of the bookkeeper's programs are in the group, so he can add them without writing a connector himself.